Finding out which breakout rooms exist in a meeting takes two lookups in a Zoom Windows Meeting SDK app: first the room IDs, then one room object per ID. Both go through `IBOData`, the interface of the Data role, which reads breakout room information. The IDs arrive as an `IList<const zchar_t*>*` from `GetBOMeetingIDList()`, and each `IBOMeeting*` comes from `GetBOMeetingByID(roomId)`. Two null checks guard this in the Zoom plugin's meeting-sdk breakout rooms example: a null ID list means there are no rooms, and a room is used only when its pointer is non-null.

```cpp
IList<const zchar_t*>* roomIds = data->GetBOMeetingIDList();
// for each ID in roomIds:
IBOMeeting* room = data->GetBOMeetingByID(roomId);
```